**Q: I've just reached the tool use part of Claude Academy's "Claude with Google Cloud's Vertex AI" course. What will I actually be building?**

You build a project that teaches Claude to set reminders for future dates. Claude gets this ability through custom tools, meaning tools that you create yourself to cover things Claude can't do alone. The target is a short, natural exchange. A user types "Set a reminder for my doctor's appointment. It's a week from Thursday," and Claude answers "OK, I will remind you." That goal takes 3 to 4 custom tools, and the project builds three of them. They are implemented one at a time, beginning with the one that gets the current date and time, which shows how tool calling works.